**Briefing: Anthropic's webinar with Zed and ClickHouse on Claude Sonnet 5**

*What it is.* "Production-Grade Agents on Claude Sonnet 5: Live with Zed and ClickHouse" is an Anthropic webinar, available on demand. Its subject is how two companies, Zed and ClickHouse, run real agentic workloads on the Claude Sonnet 5 model in production and at scale.

*Who speaks.* Three people are featured. Neel Chotai is a Backend Engineer at Zed. Ryadh Dahimene works in AI/ML Product at ClickHouse. Musa Mohannad, a member of Anthropic's Technical Staff, works in Applied AI at Anthropic.

*Anthropic's premise.* On the webinar's page, Anthropic says that Claude Sonnet 5 "brings top-tier intelligence to long-running, high-volume agent work." The page also makes a claim about cost relative to capability: the price-to-performance ratio of Claude Sonnet 5, in Anthropic's account, allows a team to use the model throughout a whole product instead of saving it for only the hardest calls.

*What viewers see.* The session contains two live product demos, one from each company. Zed shows Claude Sonnet 5 at work inside Zed's own product, and ClickHouse does the same inside its product. Both demos use real workflows, and each team presents the results that it is getting. The demos are how the two teams show what they did with the qualities that Anthropic attributes to the model.